Code that works against Claude Opus 4.6 on the Claude API should not be assumed to work unchanged against the next Opus release. On April 16, 2026, Anthropic flagged breaking changes in the API along with a tokenizer update, even though the $5 / $25 USD per MTok (million tokens) pricing stayed the same. Developers were told to consult the migration guides before upgrading to that release, Claude Opus 4.7.